**We're extending our Claude agent's unattended runs. Do we just need a reviewer checking in more often?**

Give Claude the means to check its own results. The longer an autonomous task runs, the more Claude needs to verify correctness without continuous human feedback, so verification tools belong in the agent's toolset.

For user interface work, three kinds of tool are helpful:

- the computer use tool
- the browser use tool
- a browser automation MCP server

Suppose the agent spends a session rebuilding a settings page. With one of these tools available, Claude can verify that UI work during the run, without waiting for a person to look at the screen and report back.